On a whiteboard at a podcast-transcript startup, a developer has drawn two separate upgrade tracks for a C# summarizer: one for the library and one for the revision of the Claude API that it speaks. She plans to schedule them in different sprints.

With the Anthropic C# SDK (the `Anthropic` NuGet package), the two tracks are one. The SDK links the Claude API version to its own major version number: requests use whichever API version was current when the installed major version was released. An application reaches a new API version by upgrading to a new major version of the SDK. As an example of the pairing, version 13.0.0 is the first to use API version `2026-10-21`. Her plan therefore needs a single task, the major-version upgrade, with testing scheduled around it.